A price-comparison agent checks dozens of stores and then writes one final table. To save room, old lookups are wiped automatically as it works. Since moving to Claude Sonnet 5.6, it revisits stores it already checked, and one table listed a price that no lookup had returned.

The wiping is context editing with `clear_tool_uses_20250919`, which clears old tool results. Claude 5.5 and earlier models get a warning before the clearing happens. Claude Sonnet 5.6 gets none, so it might fetch the cleared results again.

The unexplained price matches a second risk: both Claude Sonnet 5.5 and Claude Sonnet 5.6 can make up cleared values. Check that the agent keeps the results it needs. Here, that means confirming that every price required for the final table is still available to the agent after clearing.